**Q: What if my customer has never used Claude Platform at all? Is the Linked billing approval a dead end for them?**

It isn't. When the signed-in Claude account belongs to no Claude Platform organization, the approval page for Linked billing (in beta under Claude Platform OAuth) offers **Set up Claude Platform**. That option opens the Claude Console, where the person creates an organization, and afterward returns them to the approval.

Creating the organization doesn't by itself make it billable. Until it has billing set up, requests billed to it fail with `user_profile_not_billable`. If you see that error for a customer who just created their organization during approval, ask them to finish setting up billing for it.